**One `str_replace` call, annotated field by field**

The block below came from `claude-opus-5-6` over the Claude Messages API, after a user asked for help with a syntax error in `primes.py` and the application returned the file's contents. It uses the text editor tool's `str_replace` command, which replaces a specific string in a file.

```json
{
  "type": "tool_use",
  "id": "toolu_01PqRsTuVwXyZAbCdEfGh",
  "name": "str_replace_based_edit_tool",
  "input": {
    "command": "str_replace",
    "path": "primes.py",
    "old_str": "    for num in range(2, limit + 1)",
    "new_str": "    for num in range(2, limit + 1):"
  }
}
```

**Surroundings.** The response carrying this block had `stop_reason: "tool_use"` and also a `text` block pointing to the missing colon in `get_primes`. The block is a request. The application edits the file, not Claude.

**`path`, like every input,** should be validated before use, to prevent unintended changes.

**`old_str`** must match the file exactly, whitespace and indentation included. Here it keeps the line's four leading spaces. Before writing, confirm that it matches exactly one location; otherwise handle the error gracefully and report it instead of editing.

**`new_str`** repeats the same leading spaces and adds only the colon.

**`id`** is needed for the reply. The application copies it into `tool_use_id` of a `tool_result` block, which travels in a `user` message positioned after the `assistant` message that holds the call:

```json
{
  "role": "user",
  "content": [
    {
      "type": "tool_result",
      "tool_use_id": "toolu_01PqRsTuVwXyZAbCdEfGh",
      "content": "Successfully replaced text at exactly one location."
    }
  ]
}
```

The success content in this exchange is an ordinary string.